**Skill identity (MCP Skills extension)**

Skill identity in the Model Context Protocol (MCP) Skills extension consists of two parts: the identity of the originating server and the skill URI, such as `skill://code-review/SKILL.md`. A skill's name is only a label and is not guaranteed to be unique. Host applications MUST preserve both the server identity and the URI in their registries, approvals and caches.